**New multiagent sessions still use the old approval setting**

Even sessions started after the change can miss an agent's switch to `always_ask`, the policy that holds each call for approval, when another agent lists it. The listing agent has to be updated to name the new version first. On Amazon Bedrock, where Claude Managed Agents is in beta, that update swaps out the entire agent list, so send every agent, and resend `version` (`Version` in C# and Go) for the entries you aren't changing. The listing agent that needs this extra update is the coordinator.